Turning `navigate` off and `read_console` on for Claude takes two dictionary entries in Python. Each key names a member (a browser operation) of the Anthropic SDK's beta browser toolset, and each value sets `enabled`. Members whose settings stay the same are left out. The dictionary goes to the driver's constructor as `configs`, shown here with a driver class `MyBrowser` that implements `read_console`:

```python
member_settings = {"navigate": {"enabled": False}, "read_console": {"enabled": True}}
browser = MyBrowser(backend, configs=member_settings)
```